**Contacting the Anthropic account team about Claude Tag federated agent access**

Your Anthropic account team is the escalation point for federated agent access, the Claude Tag feature that connects a gateway, an AWS role, a Google Cloud identity, or an authorization server. Contact them once none of the troubleshooting entries for the feature resolves the problem. Describe the failing request: the organization name and channel, the time with its time zone, the error text Claude reported, and the matching record from your own logs. Never include a token itself in what you send.